A corporate development analyst has a narrow table of company names and revenue figures sitting in the middle of a wide, mostly empty slide area. He wants to know how to align the columns and how wide to make it. The table guidelines in `formatting-standards.md`, from the Pitch Agent's pitch-deck skill in Anthropic's anthropics/financial-services repository, cover both. Text columns are left-aligned, header and content alike. Numeric columns are center-aligned or right-aligned. Each header should align with the content of its column. On width, a table should fill the designated section and avoid floating in white space. He left-aligns the names and their header, right-aligns the revenue figures along with theirs, and stretches the table across the section.